First place on a list of Claude API savings opportunities does not mean first to be implemented. Free wins like prompt caching lower cost without lowering output quality, so they are applied early. Tradeoffs like effort and model choice change what the model can do, so they come last whatever their size. The list shown to the developer is the ranked shortlist: ordered by savings ceiling, backed by profile evidence for each figure, and explicit about its cutoff point.